**Tying a Claude Code skill to certain files**

When particular files should activate a skill, describe those files with glob patterns, formatted as they are for path-specific rules. The base for the patterns is your primary working directory, although Claude's current directory is used in some cases. They go in the `paths` field of the `SKILL.md` frontmatter, either as a YAML list or as one string with commas between patterns. Command files in `.claude/commands/` do not accept this field.

```yaml
---
description: Conventions for test files
paths: "tests/**/*.py, spec/**/*.py"
---
```